**For our network diagram: which way does the arrow point between us and Anthropic's Compliance API?**

Draw it from your systems to Anthropic. The Compliance API, which serves Claude Enterprise organizations, is a pull interface: your organization calls Anthropic's API and retrieves records, such as chats or activity, for audit and export. It acts after the fact, so whatever you fetch describes something that has already happened.

The arrow reverses for Inference hooks, a separate Claude Enterprise feature in which Anthropic calls an AI security server that your organization or its security vendor operates, before inference runs. If you want transcripts pushed to you as they arrive, that server can archive each one and always return `allow`, which is a push-based alternative to polling the Compliance API.